Ending `messages` with a prefilled assistant turn, setting a thinking budget, or sending `top_p`, `top_k` or `temperature` leads to rejection once Messages API code written for `claude-opus-4-5` or `claude-opus-4-1` points at Claude Opus 5.6. The new model also thinks on every request, and more differences exist than those named here. For budgeting, expect a cheaper rate per token than on Claude Opus 4.5 or 4.1, but allow for identical text taking more tokens.